**Q: I was poking around the `.claude/commands` folder in anthropics/claude-cookbooks and saw something about links. What is that for?**

That is `.claude/commands/link-review.md`, a command file in the anthropics/claude-cookbooks GitHub repository. Its frontmatter, the block of settings at the top of the file, states its purpose in one line:

```yaml
description: Review links in changed files for quality and security issues
```

The body of the file contains instructions for Claude. It says which files to look at, which kinds of link problems to check for, how to lay out the report, and how to post the finished review as a comment on the pull request.